The gateway client certificate in the openshell-policy design (`anthropics/claude-quickstarts`) can approve rules, create sandboxes and read sandbox logs on the NVIDIA OpenShell gateway. The reviewer service, the audit collector and the dispatcher (through the `openshell` CLI) hold it, and it never reaches a workload container, where the agent runs. `make pki` writes it under `state/openshell/pki`, readable by its owner only. Whoever holds it has the last word on a sandbox's policy until that session's next `verify-sandbox`, the proof of the policy the gateway reports.